**Enforcing Claude Code configuration that developers cannot override**

An organization that wants the same tooling, security policies, or compliance requirements applied across its fleet needs Claude Code configuration that takes priority over anything set at the user or project level. IT or DevOps can deploy it to each device at an OS-level path located outside `~/.claude`. On eligible configurations, they can instead deliver it from Anthropic's servers using the admin console. Claude Code calls this org-wide layer managed settings.